**Walkthrough: handing over the admin role with the Claude Admin API**

Priya is the only admin of a Claude Console organization and is leaving. Tomás, already a member, will take over. Two Admin API requests do the job: `POST /v1/organizations/users/{user_id}` changes a member's role, and `DELETE /v1/organizations/users/{user_id}` removes a member. Like inviting someone with `POST /v1/organizations/invites`, both are sensitive actions, requests that need an `org:admin` access token by default.

**Picking the credential.** The team's pipeline holds an access token from a federation rule with the `org:admin` scope. That token is unsuitable, since it can't invite an admin, grant the admin role, or change or remove an admin. Priya signs in with the `ant` CLI instead. The resulting access token can manage admins because she is an admin herself.

**First attempt.** Working from home, she tries to promote Tomás and gets a 400 with no error code. On a request about an admin, that calls for checking both the credential and the sending address. Her organization has IP allowlisting on, and the token has to be used from an address on the list. She reconnects from the office network, which is listed. Had both checks passed, the organization might not support managing admins through the API, and the Claude Console would be the next thing to try.

**Getting the order right.** Removing Priya first would return a 400 with `cannot_remove_last_rbac_role` in `error.details.error_code`, because no admin would remain. Tomás is therefore promoted first, and Priya's removal follows.